The "plugin triangle" in Anthropic's claude-for-legal repository refers to three plugins designed to work together: product counsel, privacy and AI governance. The AI Governance plugin (`ai-governance-legal`) is described as the third leg. Handoffs among the three are explicit, meaning that each plugin flags when another one is needed and states what question should be answered there.